The remote-control service at Lucía's museum can capture the exhibit PC's screen, click and scroll, but it cannot drag or hold a key down. She wonders whether she must write stubs that answer "not supported" for everything else before Claude can use the machine.

She does not. With the beta computer toolset (`computer_toolset_20260801`) in the Anthropic Python SDK, a `BetaAbstractComputerToolset20260801` subclass overrides only the tools its backend supports. The choices are `key`, `hold_key`, `type`, `cursor_position`, `mouse_move`, `left_mouse_down`, `left_mouse_up`, `left_click`, `left_click_drag`, `right_click`, `middle_click`, `double_click`, `triple_click`, `scroll`, `wait`, `screenshot` and `zoom`.

Any tool she leaves alone is sent to the API as `enabled: false`. If Lucía implements `screenshot`, `left_click` and `scroll`, then `left_click_drag`, `hold_key` and the rest go out disabled. One exception applies: overriding the `execute` hook marks every tool as served.